**Q: Where do I actually type the instructions to get Claude Tag looking at our alerts? Do I need a config file, and where do the results show up?**

The prompt is an ordinary Slack message rather than a config file. Write a message that mentions `@Claude` and paste it in the channel that receives your alerts. Claude Tag then checks the connected dashboards or investigates the alert, depending on what you asked for. It posts its progress in that thread as it works, and the findings land in the same thread. The channel must have a Monitoring connection, such as Datadog, Sentry or PagerDuty, because that connection is how Claude reads dashboards and alert state.